**`promptCacheTtl` and `subagentPromptCacheTtl`**

`promptCacheTtl` and `subagentPromptCacheTtl` are a pair of Claude Code settings for the prompt cache's time to live (TTL). They were added in version 2.1.243, dated August 25, 2026, for users who connect with an API key or through a cloud provider. Together they let those users hold a 1-hour prompt cache on the main conversation and leave subagents at 5 minutes.